Webhook subscription identity in SEP-3415, the Model Context Protocol (MCP) Events Extension (created 2026-10-05, status Final), is a tuple:

```
(principal, delivery.url, name, arguments)
```

It combines the authenticated principal, the callback URL, the event type's name and the subscription arguments, which is everything that semantically defines a subscription. Subscribing is therefore naturally idempotent, and the client has no identifier to generate or persist. The server derives an `id` for the subscription, but that value is only a routing handle and is not a capability.